**Since I equip an agent with both Skills and MCP servers, I figured Skills are remote services too. Correct?**

No. They share a spot in the setup but not a location. In the Agent Skills architecture, the agent configuration contains the core system prompt, the equipped Skills (such as `bigquery`, `docx` or `pdf`) and the equipped MCP servers.

From there the two diverge. A Skill's contents live in the file system of the agent's virtual machine, the computer that provides Bash, Python and Node.js, in directories like `skills/pdf/`. The equipped MCP servers connect to remote MCP servers elsewhere on the internet. Claude reaches a Skill by reading and running files on its own machine, while the MCP side depends on a connection to a remote server.